**Bash output, file mentions and thinking in a reusable Claude Code command**

A user might want one reusable Claude Code command that draws on bash output, points to a file with an @-mention, and turns on thinking through thinking keywords. All three capabilities were added on June 24, 2025, in Claude Code version 1.0.30. The feature that received them was custom slash commands.